**Calling the Claude Tag API without setting version and beta headers**

Each request to the Claude Tag API (beta, Claude Enterprise organizations only) carries an `anthropic-version` header and an `anthropic-beta` header. With cURL the developer writes them out. Two clients take care of both headers automatically: the SDK and the `ant` command-line tool. A developer who works in a terminal finds the Claude Tag endpoints in `ant` under this prefix:

```
ant beta:organization:claude-tag
```